Creating agenda items, blocks, campaigns and contacts through Claude maps to four tool names: `create_agenda_item`, `create_block`, `create_campaign` and `create_contact`. The same tool list also holds `build_agent`, `complete_import` and `counts_by`. That list is the one published in the Claude marketplace for the RSVPify connector, which lets users run event operations in the RSVPify platform from a conversation with Claude.